**Do matching timestamps prove my pages are consistent?**

*Every page of my multi-page project report shows an identical `data_refreshed_at`, so I take it that nothing changed while I paged through. Safe assumption?*

No. In the Usage and Cost Analytics API's beta reports by project and project tag (header `analytics-usage-cost-2026-08-24`), each page repeats the timestamp of the first page. Results can change between pages, and the timestamp won't reveal it.

It is useful for comparing separate requests, such as a grouped report and its total. Different timestamps mean that the data was refreshed between them. Every response carries the field beside `data`. Java and PHP call it `dataRefreshedAt`, while C# and Go use `DataRefreshedAt` beside `Data`.